**A hand-set token fails and no login page appears**

Platform engineer Mei wrote a bearer token into her team's tool configuration. Claude Code reports a failed connection, and the browser login she expected as a backup never opens.

When a remote MCP (Model Context Protocol) server rejects a configured `Authorization` header while Claude Code is connecting, there is no OAuth fallback. She has three fixes to try in her `headers` or `headersHelper` configuration:

- Confirm that the token is valid for the MCP endpoint.
- If the header uses a `${VAR}` reference, check whether Claude Code reads that variable as empty. In a remote server's `url` and `headers`, credential variables such as `ANTHROPIC_AUTH_TOKEN`, `AWS_BEARER_TOKEN_BEDROCK` and `NPM_TOKEN` are read as empty, while a name such as `API_KEY` expands.
- Remove the header so the OAuth flow is used.

```json
"headers": {
  "Authorization": "Bearer ${API_KEY}"
}
```